Event ordering is not guaranteed for Claude Managed Agents (beta) webhooks. `session.status_idled` might reach your endpoint ahead of `session.outcome_evaluation_ended`, even when the outcome was produced first. Likewise, a resource's `.deleted` event can show up before its `.archived` event. Base your application's state on the resource you fetch through the API, and draw no conclusions from the sequence in which events arrive.